**Q: Several subpoenas have come in from one lawsuit, and none of us recognize the case name. What does the litigation-legal plugin do with something like that?**

Two rules in the portfolio cross-check apply, the step where the subpoena-triage skill in Anthropic's litigation-legal plugin compares a subpoena with the matters already tracked. For a third-party subpoena whose caption is not recognized, the skill tells Claude to capture the parties and log it as a standalone inbound item. For multiple subpoenas from the same case, it tells Claude to flag coordinated issuance, because a single response strategy may apply to all of them.